**Q: We're building a Zoom tool that sets up team chat channels for the logged-in user, invites people and tidies up afterward. What scope covers that, and how far does it go?**

Look at the classic OAuth scope `chat_channel:write`, described as "View and manage current user's team chat channels". The Zoom plugin's scopes reference in Anthropic's knowledge-work-plugins repository lists APIs for creating, updating, deleting, batch deleting, joining and leaving channels under it. For membership, it covers inviting members, removing them one at a time or in batches, promoting members to administrators and batch demoting administrators. Channel mention groups are included too: creating, updating and deleting them, and adding or removing their members.